`$.session.start` fires the `session.start` event in a Claude Code mod test, which runs the mod's `session.start` hook. Two stubs, hooks registered with `on` that answer in Claude Code's place, go before it. The `session.start` stub answers the event once the hook passes it on with `next(e)`. The `command.register` stub is needed when the hook calls `$.command.register`.

```typescript
on('session.start', () => ({ cwd: '/work' }))
on('command.register', () => ({ value: undefined }))
await $.session.start({ surface: 'terminal', isInteractive: true, cwd: '/work' })
```